**In VS Code, Claude made several edits in a row, and a problem from an early one only got reported with a later edit. Is something broken?**

Nothing is broken; it is a known trade-off. Claude Code 2.1.327 (November 17, 2026) improved speed in the VS Code extension when Claude makes several edits consecutively. Queued edits share one wait for new problems, which is where the time is saved. The caveat is that a problem may be reported with a later edit. When you see a problem reported during a run of edits, consider the earlier edits in that run as possible causes too, and not only the one it arrived with.